**Letting a coding agent work inside Slack**

Someone who works in Claude Code or Cursor IDE may want an agent to act in their Slack workspace directly: looking up messages, sending communications or managing canvases, all from plain natural-language requests. The configuration that makes this integration possible for both tools is packaged as the Slack plugin. Anthropic's knowledge-work-plugins GitHub repository lists it in the `partner-built/slack` folder.